**Where to find Allow for your organization, and its side effect**

**Allow for your organization** sits in the **Inference hooks** section of the **Data and privacy** page, under **Organization settings** in claude.ai. For a Claude Enterprise organization, switching it on unlocks the Inference hooks settings page. The switch also forces **Enforce verdicts** off every time, so it never begins inspection on its own. A configuration that had enforcement on before is no exception: its traffic goes uninspected until someone turns **Enforce verdicts** on again.